Every evening, a script at a boat-marina booking service emails itself the number of access records it saw, hoping to notice if history ever changes. A count cannot show that older entries stayed the same.

Stronger evidence comes from the Access Transparency transparency log on Claude Platform (beta). It publishes checkpoints, which are signed statements that commit to every entry so far. With Anthropic's open-source verifier:

1. Run `axt-verify --save FILE` to write the checkpoint that the run verified, verbatim.
2. Copy that file to storage the marina controls, for example daily.
3. On a later run, pass it with `--from FILE`. The log must prove that it still extends that checkpoint, or verification fails.

One exception applies to old archives. If the key that signed the file has since rotated out, it goes in with `--from-trusted` instead of `--from`.